**`client.beta.messages.create(...)` and its `betas` list**

`client.beta.messages.create(...)` is the Claude Python SDK call for a message request with beta (experimental) features enabled. Names listed in its `betas` argument are sent by the SDK as the `anthropic-beta` header. The call below asks `claude-opus-5-6` for up to 1024 tokens with the context editing beta active:

```python
client = Anthropic()

response = client.beta.messages.create(
    model="claude-opus-5-6",
    max_tokens=1024,
    messages=[{"role": "user", "content": "Hello, Claude"}],
    betas=["context-management-2025-06-27"],
)

print(response.content)
```

Like any beta, context editing may change in breaking ways with notice.